**The five Spark personas compared**

The partner-built Common Room plugin for Claude draws on Common Room signal data, including research from RoomieAI and Spark. The Contact Signals Interpretation Guide in its contact-research skill contains a Spark persona classification, which describes the role that a contact plays at an account. There are five personas: Champion, Economic Buyer, Technical Evaluator, End User and Gatekeeper.

| Persona | Defining trait | Influence or caution |
|---|---|---|
| Champion | Daily user | Advocates internally |
| Economic Buyer | Holds budget authority | May not use the product directly |
| Technical Evaluator | Evaluates fit and integration | Influences technical decisions |
| End User | Primary product user | Influences renewal through NPS/feedback |
| Gatekeeper | Controls access | Must be navigated carefully |

Product use separates some of these roles. The Champion and the End User are both defined partly by using the product, but their influence takes different routes. A Champion speaks up for the product inside the company, while an End User affects renewal through feedback and NPS (Net Promoter Score). The Economic Buyer is the one persona that the guide describes as possibly not using the product directly, even though this person holds authority over the budget.

The Technical Evaluator and the Gatekeeper are defined by function. The first assesses fit and integration and shapes technical decisions. The second controls access, and it is the persona for which the guide attaches a handling caution: navigate carefully.

The word "champion" also appears among the guide's relationship signals. Consistent activity across multiple channels is read there as the mark of a champion or a highly engaged user, and the contact is therefore rated high-value.